**Q:** I keep getting lost among all the interfaces in the Zoom Video SDK for Windows. Is there a short way to remember where to look for things?

**A:** The singleton hierarchy guide in the Zoom plugin of Anthropic's knowledge-work-plugins repository sums it up this way: "Start at `IZoomVideoSDK`, navigate to helpers for YOUR streams, navigate to users for THEIR streams." `IZoomVideoSDK` is the root object. Helpers control the local user's own streams, and user objects lead to other people's streams.

```cpp
sdk->getVideoHelper()->startVideo();  // Starts YOUR camera

IZoomVideoSDKUser* remoteUser = ...;
remoteUser->GetVideoCanvas()->subscribeWithView(hwnd, ...);
```

The first call goes through a helper and starts your camera. The second goes through a remote user and shows that person's video.